**One scope should cover the whole Zoom Video SDK API, right? I'd like to request it once and move on.**

That assumption doesn't hold. According to the Video SDK API reference in the partner-built Zoom plugin for Claude, scope names are defined per operation, and they frequently use granular scope names. The reference is an inventory of methods, paths, summaries and operation IDs, and it directs you to the Zoom API Hub operation page for the exact scopes. Do that check before implementation, for each operation you plan to call. If your app creates sessions and also lists recordings, look up both operations separately.